**A runtime-built PHP array as Claude's response schema**

PHP code that assembles its field list at runtime ends up with an associative array, and that array can serve directly as the JSON schema for Claude's structured outputs, which make the reply conform to a schema. It needs `'additionalProperties' => false` on every object, and unsupported features must be removed because they return a 400 error.

```php
use Anthropic\Messages\JSONOutputFormat;
use Anthropic\Messages\OutputConfig;

$schema = [
    'type' => 'object',
    'properties' => [
        'title' => ['type' => 'string'],
        'in_stock' => ['type' => 'boolean'],
    ],
    'required' => ['title', 'in_stock'],
    'additionalProperties' => false,
];

$outputConfig = OutputConfig::with(format: JSONOutputFormat::with(schema: $schema));
```

That value is passed as the `outputConfig:` argument of `$client->messages->create()` in the Claude PHP SDK.